**How do I start a cloud session? Browser only?**

*I've only seen people do it from the website.*

The website is one of five entry points. A Claude Code cloud session, meaning one that runs on cloud infrastructure and carries on after you close your laptop, can be started from:

- claude.ai/code
- the Claude mobile app
- the Desktop app with **Cloud** selected
- a cloud scheduled task
- the command line, with this flag:

```
claude --cloud
```

In the Desktop app, check the selection before you begin: **Cloud** gives you a cloud session, while **Local** gives you a local session.